**Q: Enterprise admin here. Which of Claude's dashboard, animation, doc, slide, and design tools do I need to enable myself?**

Claude Dashboards and Claude Motion are the two that need action. Both are off by default for Enterprise, and you can turn them on in Organization settings > Artifacts. Claude Docs, Slides, and Design follow a different schedule: Anthropic's October 8, 2026 announcement said they turn on by default October 15, and that admins could turn them on earlier, starting the day of the announcement. Dashboards and Motion were announced in beta, while Docs, Slides, and Design left beta on that date.